June 30, 2026 was the postponed effective date that Anthropic's AI Governance Currency Watch recorded, as of May 2026, for Colorado's state AI law, with SB 25B-004 as the bill that moved it. The date could slip again: a rewrite called the ADMT Framework was pending and would shift it to January 2027. The watch list, `references/currency-watch.md` in the `ai-governance-legal` plugin, names the Colorado Attorney General as the office to verify with. The law concerned is the Colorado AI Act, SB 24-205.